"In-region only" means direct single-region routing without an inference profile, and in Asia Pacific the Messages API of Claude in Amazon Bedrock lists it for two regions: Tokyo (`ap-northeast-1`) and Melbourne (`ap-southeast-4`). Osaka lists Global plus JP, and Sydney lists Global plus AU, where JP and AU are inference profiles that route across several regions in a geography. Seoul, Mumbai, Hyderabad, Singapore, and Jakarta list the Global endpoint type and nothing else.